A teammate messages Amara, who supports developer tooling at her company: his unattended Claude Code tasks seem stuck, and he can't tell whether whatever runs them is even alive. Her first instinct is to have him list processes and open files in his home directory.

One command gives her the picture without reading any files directly:

```bash
claude daemon status
```

It inspects the supervisor, the background service that runs Claude Code background sessions after the terminal or agent view (in research preview) is closed. The output reports four things: whether the supervisor is reachable, its process ID and version, the socket directory, and how many background sessions are live.

Amara asks him to paste that output. It also warns when the running supervisor is on a different version than the `claude` he invoked, which happens after an update the supervisor hasn't restarted into yet.